**The `path not read` message in Claude Code**

`path not read` is a Claude Code plugin error. It reports that a plugin names an MCP or LSP server file and Claude Code declined to read that file because of how its path is written. A typical instance looks like this:

```text
mcp-servers path not read: ./sub/../x.json is absolute or has a ".." part
```

The failure is partial. Claude Code still loads everything else in the plugin, and only the servers defined in the unread file are missing.